On a single Linux box, a veterinary clinic group runs the containers that let Claude read appointment calendars. After the data directory was rebuilt and the installer ran again, the developer needs a quick way to tell whether the server certificate on disk really came from the authority stored beside it.

This is the opening check when a Claude Enterprise MCP tunnel on Docker Compose moves to a certificate authority (CA) that setup added. From the install's deployment directory on the first host, with OpenSSL 3, run:

```bash
sudo openssl verify -no-CApath -no-CAstore -CAfile data/ca.crt data/tls.crt
```

Here `data/ca.crt` is the stored CA and `data/tls.crt` is the stored server certificate. If the command prints `OK`, the CA signed the certificate and the switch can proceed. If it prints anything else, the developer goes no further and leaves every CA on the tunnel unrevoked.